"Matches" and "applies" are two separate terms that Claude Approvals uses for the relation between a policy rule and a file changed in a pull request. A rule *matches* the file when its `paths` list includes the file and no `"!"` item takes the file back out. A rule *applies* when three things hold together: it matches, its `mode` is `enforce`, and its `if` condition is either true or absent. Every rule that applies also matches, but a matching rule need not apply.